For a month-long trial, Sofia gave one Slack channel its own Claude model. The trial is over, and she wants the channel to follow the company-wide choice again. Her first idea was to look up that model and copy it into the channel by hand.

The Claude Tag API, in beta for organizations on a Claude Enterprise plan, has a direct way. Sending `null` for a channel setting returns it to the value from the workspace or from the **Slack** page in Claude Tag settings. Sofia posts this body to `/v1/organizations/claude_tag/slack_channels/$CHANNEL_ID`, where `CHANNEL_ID` is the `slch_` ID from setup:

```json
{"settings": {"model": null}}
```

One setting is an exception. `reply_mode`, which controls when Claude replies, can't be cleared, so for that one she would send `{"type": "automatic"}` in place of `null`.